A HIPAA-enabled Claude Enterprise organization may find that its Business Associate Agreement (BAA) covers chat, local Claude Code, and local Cowork, while Claude Code cloud sessions, cloud scheduled tasks, Remote Control, unified Claude (chat plus Cowork), and Cowork in the cloud cannot be used. That pattern identifies the "Claude Code and Cowork (local mode)" configuration. To gain coverage for cloud sessions, cloud scheduled tasks, Remote Control, and unified Claude, each once it is on, the organization moves to the unified HIPAA configuration. The move does not make Cowork in the cloud available.